To save database space, Kenji wrote a cleanup step for his game studio's narrative-writing tool. It keeps the readable summary of earlier conversation turns and drops two unreadable strings that look like noise.

Those strings have to survive. The summary arrives from the Claude API's beta Messages API (`POST /v1/messages`) as a `compaction` content block, which stands in for the messages it summarizes. Its `encrypted_content` field is opaque metadata from prior compaction and is to be round-tripped verbatim. Its optional `signature` field is a signature over the summary and is likewise to be sent back verbatim with the block.

Kenji replaces his cleanup with plain Python that saves and restores the full block:

```python
import json

saved = json.dumps(block)      # the whole compaction block
restored = json.loads(saved)   # include this in the next request
```

No trimming, truncating or rewriting touches either string between the response and the next request.